**Acknowledge first, then fetch the bucket**

Order matters when Anthropic reports that a customer-owned storage bucket failed its daily check or passed it again. The receiving server answers the delivery with a `2xx` status before anything else, and only afterward asks the Claude Admin API about the bucket named in the event's `data.id`. Either an `org:admin` token or an Admin API key works as the credential, and `anthropic-beta: efs-2026-10-01` has to be sent. The request is `GET /v1/organizations/external_storage/{external_storage_id}`, and it is the same for both beta organization webhook events, `external_storage.failed` and `external_storage.recovered`.